**Q: Zoom Apps SDK mail features: can I call them from anywhere in the Zoom client?**

They are limited to one place. The Zoom Mail reference in the partner-built Zoom plugin (anthropics/knowledge-work-plugins) says that the mail features of the Zoom Apps SDK, the npm package `@zoom/appssdk`, work only in the Mail tab of the Zoom client. A mail plugin can see where it is running from the response to `sdk.config`, whose `runningContext` will be `"mailTab"` when the app is in Zoom Mail:

```javascript
let sdk = window.zoomSdk;

const configResponse = await sdk.config({
  popout: true,
  capabilities: ['insertContentToMailActiveEditor'],
  version: '0.16'
});

console.log('Running in context:', configResponse.runningContext);
```

The reference also warns against declaring `let zoomSdk`, because the SDK already defines `window.zoomSdk` globally and redeclaring it causes an error.